The `type` attribute of a content block in the Anthropic Ruby SDK returns a Ruby Symbol, such as `:text` or `:thinking`. Content blocks are the entries of `message.content`, the array inside a Claude API response. Because the value is a Symbol, the correct test for a text block is `block.type == :text`. A comparison with the String `"text"` does not match and should not be used.

```ruby
message.content.each do |block|
  puts block.text if block.type == :text   # Symbol, not "text"
end
```